**Response shape of List External Keys**

List External Keys, the Claude API endpoint at `GET /v1/organizations/external_keys`, returns an object with two fields. The first, `data`, is an array of `ExternalKey` objects, which represent the external key configs in the caller's organization. The second, `next_page`, is either a string or null: an opaque cursor for the next page, or null if no more results exist.

```
data: array of ExternalKey
next_page: string or null
```